**What does MSApps Mac Agent Hygiene actually delete? Caches of what?**

The caches it clears are regenerable ones, meaning data that can be rebuilt after removal. The Claude marketplace listing for MSApps Mac Agent Hygiene names three kinds: Xcode DerivedData, leftover plugin clones, and browser-profile caches. The plugin targets these on a Mac that runs Claude Code agents, with the aim of stopping the disk from filling up. Cache clearing is one of its two cleanup tasks; the other is reaping stale git worktrees that are clean and already pushed. The listing sums up the workflow as "Plan first, apply on confirm."